A recruiting software company runs everything from one AWS account on Amazon Bedrock: requests from large business customers, requests from all other customers, and its own staff's experiments with Claude. It wants to stop data storage for some customers only, and hopes for a per-request switch.

Zero data retention (ZDR) for end customers on Amazon Bedrock works at the level of the whole AWS account. After an account is opted in, ZDR applies to everything that account sends to the models in AWS's program. The company therefore needs a second AWS account, left out of the opt-in, for end customers who aren't eligible and for its own usage.

AWS's program might also be narrower than the list of models in the company's terms with Anthropic. A model named in the terms may be missing from the program, so setup includes a later step that checks each model.